`companyAnnouncements` is a Claude Code setting that shows an organization's announcements to users at startup. Its value is an array of strings, and it can go in any settings file: user, project, local, or managed. The key is unset by default, so no announcement appears. When the array has several entries, users can see a different, randomly picked one at each launch after their first.

```json
{
  "companyAnnouncements": [
    "Welcome to Acme Corp! Review our code guidelines at docs.example.com"
  ]
}
```